Pricing new work against actual orders, inventory, production steps and job costs is possible because Claude retrieves those records from Oracle NetSuite while drafting a quote. In the quoting process, Claude can go through the customer's request, note the information that is missing, compare what similar jobs cost and prepare a draft, which the estimator then checks and releases. Both the quoting process and the NetSuite connector belong to Anthropic's Claude for Manufacturing plugin.